A consulting firm's developer prepares a report on cloud conversations with Claude begun since the start of June 2026. His script pulls the entire history and drops older rows afterward.

The Compliance API remote session list, available to Claude Enterprise organizations, can bound results in time itself. It takes `created_at` range parameters with the operators `gte`, `gt`, `lt`, and `lte`, and the values are in RFC 3339 format. This cURL request lists sessions created on or after June 1:

```bash
curl --fail-with-body -sS -G \
  "https://api.anthropic.com/v1/compliance/apps/sessions/remote" \
  -H "x-api-key: $ANTHROPIC_COMPLIANCE_ACCESS_KEY" \
  -H "anthropic-version: 2026-10-21" \
  --data-urlencode "created_at.gte=2026-06-01T00:00:00Z" \
  --data-urlencode "limit=100"
```

The lower bound here is `created_at.gte`. An upper bound uses the `lt` or `lte` operator on the same `created_at` field.